A developer who copies a sample `resources/list` or `resources/read` request from the Model Context Protocol (MCP) 2026-07-28 specification gets an incomplete message, because those samples are shortened. What they omit is the metadata made up of `io.modelcontextprotocol/protocolVersion`, `io.modelcontextprotocol/clientInfo`, and `io.modelcontextprotocol/clientCapabilities`. This metadata is known as `_meta`, and the protocol makes its required fields mandatory (MUST) on every request a client sends.